**Q: I have one customer complaint and want others about the same problem, but people word things differently. Do I need to guess every keyword for Claude to search Databricks?**

No. For pattern matching with Claude's Databricks integration, use "find similar" language in your prompt. An example is "Find feedback that mentions issues like this complaint." Claude can search through AI Search (formerly Vector Search), the semantic indexes that your organization builds on its documents and datasets. These indexes match on meaning, so conceptually similar content can surface even when the exact keywords differ. The same phrasing suits related issues, similar transactions, or comparable situations, provided the material is in one of your AI Search indexes.